**I assumed that in Go I'd have to hand-write the loop of calling Claude, running tools and sending results back. Is that still so?**

No. The Claude Go SDK has a tool runner (beta) that handles this cycle. Create it with `client.Beta.Messages.NewToolRunner`, passing a slice of tools and an `anthropic.BetaToolRunnerParams` that wraps the model, token limit and messages. Then `runner.RunToCompletion(ctx)` returns the final message and an error. Below, `searchDocuments` is a tool built with `toolrunner.NewBetaToolFromJSONSchema`.

```go
client := anthropic.NewClient()
ctx := context.Background()

runner := client.Beta.Messages.NewToolRunner(
	[]anthropic.BetaTool{searchDocuments},
	anthropic.BetaToolRunnerParams{
		BetaMessageNewParams: anthropic.BetaMessageNewParams{
			Model:     anthropic.ModelClaudeOpus5_6,
			MaxTokens: 1024,
			Messages: []anthropic.BetaMessageParam{
				anthropic.NewBetaUserMessage(anthropic.NewBetaTextBlock(
					"Search for information about the climate of San Francisco",
				)),
			},
		},
	},
)

finalMessage, err := runner.RunToCompletion(ctx)
if err != nil {
	log.Fatal(err)
}
fmt.Println(finalMessage)
```